**Restricted compliance configurations and Claude Tag channel removal**

A restricted compliance configuration, such as zero data retention, changes how channel removal works in the Claude Tag API, a beta for Claude Enterprise organizations. Under it, a Slack channel's `enabled` setting, which says whether Claude is on, can't be changed. Removal succeeds even while Claude is on, so the usual step of turning Claude off is skipped and only the channel's `slch_` ID has to be found.